# Design note: request budget for a Plugin version report

**Goal.** A nightly job records the version history of many Plugins by calling List Plugin Versions (`GET /v1/organizations/plugins/{plugin_id}/versions`) in Anthropic's Plugins API. The job targets Claude Enterprise organizations, the only ones with this API. Claude Platform (Claude Console) organizations and organizations with HIPAA readiness enabled are excluded.

**Constraint.** The rate limit is 300 requests per minute, and it is not reserved for this endpoint. Every Plugins API `GET` request and every validation request shares it. The limit applies to the organization in which the key was created. For a key that has no organization of its own, it applies to the parent organization.

**Decision 1: larger pages.** The optional `limit` query parameter controls items per page, with a default of 20, a minimum of 1 and a maximum of 1000. A Plugin with 200 versions takes ten default-sized pages, whereas `limit=1000` fits them all in one. The job sets `limit=1000` for full histories.

**Decision 2: `limit=1` for the summary view.** The list runs newest first, so a dashboard row that shows only the most recent version needs a single item.

**Decision 3: one throttle per key organization.** If the job uses a key with no organization of its own, it must send the `organization_id` query parameter on every request. Changing that parameter between requests does not change where the limit is counted, so all workers share a single counter, set below 300 per minute to leave room for other Plugins API traffic.